Staring at a **Delete app** button and a notice that a service account no longer exists, the on-call engineer for a restaurant menu translator wonders whether the product's registration is beyond saving. No customer is being charged, and new sign-ups fail at the final step.

These symptoms match an archived operator service account in Linked billing, the beta Claude API feature where customers pay through their own Claude organization. The operator is the only account that can bill linked customers. Until the app has a new one, nothing can bill as the app, and `auth.claude.com` refuses every code exchange, the step that trades a one-time code for a connection.

The engineer doesn't need to delete the app, despite the button in the Claude Console. A new operator fixes it, and every customer links again. If the default workspace is archived too, Anthropic support is required.